**A sudden drop in context size mid-task**

A plot of an agent's context tokens per turn normally climbs without pause. If the line instead falls steeply partway through and the agent keeps working, the history has likely been swapped for a summary that the model wrote. That swap lets the task continue in a small window rather than one that only grows. In the Claude API this behavior is compaction, configured as a `compact_20260112` edit inside `context_management` with the `compact-2026-01-12` beta, and it occurs when input tokens pass the configured trigger (50K at the lowest).